`succeeded()`, `errored()`, `canceled()` and `expired()` are the four outcome accessors on `result()` of a `MessageBatchIndividualResponse`, the Anthropic Java SDK object for one request in a Claude Message Batches API batch. Each is checked with `ifPresent`, and `customId()` identifies the request. A request that expired needs to be resubmitted.

```java
String id = response.customId();
response.result().succeeded().ifPresent(ok -> System.out.println(id + ": ok"));
response.result().errored().ifPresent(failed -> System.out.println(id + ": error"));
response.result().canceled().ifPresent(canceled -> System.out.println(id + ": canceled"));
response.result().expired().ifPresent(expired -> System.out.println(id + ": expired - resubmit"));
```